Progress on a long job is easy to lose track of. A furniture restorer has a single task for a client's dining table and wants a running record under it: stripped the old finish, waiting on wax, client approved the colour. Yesterday Claude logged one entry with the wrong wood named, and she wants that fixed.

Taskaid, a personal workspace for task management and day planning that connects to Claude, supports this kind of record. With Taskaid connected, Claude can add a dated comment to a task, so each update carries the date on which it was made. Claude can also correct one of its own comments. The entry naming the wrong wood is one Claude wrote, so the restorer can ask it to amend that comment.